Two occurrences of the same mistake are the threshold at which a team should write the correction down for Claude, according to a working rule in Anthropic's AI-native SDLC playbook. The place it gets written has a length limit too: less than a page. Stale lines carry a cost, the playbook explains, because the whole file is read when a session starts and outdated content occupies context without helping. Both pieces of advice concern CLAUDE.md, the repo file that gives Claude Code the context a new joiner would need.